**I'm porting a Claude agent from Python to Go and looked for the tool runner next to the regular messages calls. Is it Python-only?**

No, Go has it too. The tool runner, which executes the agentic tool loop for you, sits under the beta messages namespace in each Claude SDK, and the spelling follows each language's style. Go's name differs the most, because it starts with `New`:

- Go: `client.Beta.Messages.NewToolRunner()`
- Python: `client.beta.messages.tool_runner()`
- C#: `client.Beta.Messages.ToolRunner()`
- TypeScript: `client.beta.messages.toolRunner()`
- Java: `client.beta().messages().toolRunner()`
- PHP: `$client->beta->messages->toolRunner()`

Java reaches the namespace through method calls, `beta()` and `messages()`, while PHP uses arrow access on `$client`.